**Q: We're not doing meetings at all. We work with Zoom's chat, phone and contact center products. Is there anything in the Zoom plugin for Claude aimed at those?**

There is. The Zoom plugin, at `partner-built/zoom-plugin` in Anthropic's `anthropics/knowledge-work-plugins` repository, has four product-specific build workflows:

- `/build-zoom-team-chat-app` builds Team Chat user or chatbot integrations.
- `/build-zoom-phone-integration` builds Zoom Phone integrations around Smart Embed, APIs and events.
- `/build-zoom-contact-center-app` builds Contact Center app, web or native integrations.
- `/build-zoom-virtual-agent` builds Virtual Agent web or mobile wrapper integrations.

The first three match the products you named, and the fourth covers Virtual Agent. Their skills sit in `skills/team-chat/`, `skills/phone/`, `skills/contact-center/` and `skills/virtual-agent/`.